A language-tutoring app needs to change its instructions halfway through a lesson, once a learner moves from vocabulary drills to free conversation. The developer wants the new instructions to arrive at that point in the chat, and the company ships on more than one cloud.

Mid-conversation system messages on Claude Platform fit this need: a system message is placed partway through the conversation. The feature is generally available (GA) on the Claude API, Claude Platform on AWS, Amazon Bedrock, Vertex AI and Microsoft Foundry, although Bedrock's InvokeModel API takes such messages on fewer models and its Converse API takes none.

Model choice matters. The supported list is Claude Opus 5, Opus 5.6, Opus 5.5, Opus 4.8, Fable 5, Fable 5.1, Fable 5.2, Mythos 5, Mythos 5.1, Mythos 5.2, Sonnet 5.6, Sonnet 5.5 and Haiku 5.5. Claude Sonnet 5 is excluded, so a tutor running on it must switch models first.